An entry in the paging-log template of Anthropic's On-Call Kit (anthropics/oncall-kit) opens with a markdown heading that holds three items: a timestamp, the signal and the DECISION.

```
## {{ts}} · {{signal}} · DECISION: {{page @handle / no-page → morning log}}
```

The DECISION takes one of two forms, "page @handle" or "no-page → morning log". Below the heading come five bulleted fields in this order: Values, Clause, Ambiguity, Ladder and Links.